**How to look up chDB's listing and check its status**

Someone who wants to know whether the chDB plugin appears in Anthropic's Claude plugin marketplace, and how it is labeled there, can check in three steps.

1. Open https://claude.com/marketplace/plugins/chdb. This is the marketplace page for chDB, found under the `/marketplace/plugins/` path on claude.com with the lowercase slug `chdb`.
2. Read the label shown with the plugin's name. For chDB, the label is "Anthropic verified".
3. Find the "Plugin source" entry on the same page, which offers a link with the text "View source".

A colleague might ask, for example, "Is there a chDB plugin for Claude, and has Anthropic verified it?" The answer to the first part is yes, because the Claude plugin marketplace lists a plugin named chDB. For the second part, the marketplace displays the words "Anthropic verified" on that plugin's page.